**Five misconceptions about Claude API limits and retries**

**"A low request count keeps me safe from 429s."** The Claude API limits three quantities per minute: requests (RPM), input tokens (ITPM) and output tokens (OTPM). A handful of very long prompts can exceed ITPM and draw an HTTP 429 while RPM is barely used.

**"Every 429 clears after a short wait."** One kind does not. When the usage tier's monthly spend cap is reached, retries fail until access resumes. That response has no `retry-after` header, and on the Messages API its `error.details.error_code` is `enforced_spend_limit_reached`.

**"I have to write all retry logic myself."** The Anthropic SDKs already retry 429 and 5xx errors with exponential backoff, meaning progressively longer waits. The default is `max_retries=2`. Those retries are of no use against a spend-cap 429.

**"After a 529, retrying is my only option."** Backoff comes first for a 529 (`overloaded_error`), but other measures exist: queue the requests, distribute them over a longer period, or move to a different model. Haiku is often less loaded.

**"With a single JSON output schema, the compilation limit can't affect me."** On Claude Opus 5.6 and Claude Sonnet 5.6, each organization has a share of time for compiling JSON output schemas. Four setups make it more likely to run out even with one schema: Amazon Bedrock, Vertex AI, HIPAA readiness, and a customer-managed encryption key. Slowing the rate of requests is the response there.